Chloe tests a game's interface by sending Claude Code screenshot after screenshot in a single session. Eventually she hits this:

```text
An image in the conversation exceeds the dimension limit for many-image requests (3000px). Run /compact to remove old images from context, or start a new session.
```

A tighter size limit applies when a request carries many images: 3000 pixels on the longest edge once more than 20 are in context. The number in parentheses is the pixel limit named in the API's error, so she should read it from her own message. To recover, she runs `/compact` at the Claude Code prompt if the message names that command, which removes old images from context. Otherwise, she starts a new session and attaches fewer images.